**Writing guide: helpful messages for budget failures in an internal tool**

An internal console that wraps Claude Managed Agents session budgets (beta) cannot explain a failure from the status code alone. All five rejection cases in the budget error reference return 400. Use the kind of request that failed, together with the error message, to choose the wording shown to the operator. "List cost" below means spend priced at public list rates.

| Failed request | Reason for the 400 | Suggested wording |
| --- | --- | --- |
| Sending `user.message` or another work-starting event | The session is at or over its budget | "This session reached its cap. Change or remove the budget first." |
| Updating the cap | The value is at or below the consumed list cost | "Enter a cap above what the session has spent." |
| Adding a budget | The session was created without one, or its budget was removed | "This session cannot take a budget." |
| Any budget value | `amount` is not whole cents, is zero or negative, or `currency` is not `USD` | "Use whole cents: 2000 means $20." |
| Creating a budgeted session | A referenced model has no public list price | "One of the configured models cannot be priced." |

Three details improve these messages:

- For the first row, display the API's own text too, since it names the settle events (events that finish work already in progress) the session still accepts.
- For the fourth row, validate before sending. `"25.00"` is rejected, and $25 is written `"2500"`.
- For the last row, list where to look: the session's agent, the agents in `predefined_agents` under `subagents` or `workflows`, and the advisor.